**Q: We inject retrieved notes into each outgoing message but save just the user's raw text. Injected context is disposable, isn't it?**

Not with preserved thinking, which models such as Claude Sonnet 5.6 and Claude Opus 5.5 have. Claude's thinking was produced after the message as it was sent, notes included. Rebuild the history from the raw text and the next Claude API request puts different content before the same thinking. That can invalidate the thinking, fail the prefix check, and return a 400 error.

Save whatever context your code adds together with the message it was added to, and replay both. A related case: when your user types something during a tool loop, add those words to the user message.